**Q: Does the litigation-legal `/portfolio-status` report put a dollar exposure figure on every materiality bucket, and can I treat those numbers as precise?**

No on both counts. The rollup in this claude-for-legal skill counts matters in four materiality categories: Reserved, Disclosed, Monitored and None. Only Reserved and Disclosed get a value in the "Total exposure (midpoint)" column, while Monitored and None show a dash. The skill also says it should not "pretend precision it doesn't have": exposure midpoints are rough and should be labeled that way.

Next to the materiality table, the report includes a table of matters by stage, covering pleadings, discovery, dispositive motions, trial prep, settlement and appeal.